Having just approved the design for her invoice-checking agent, a bookkeeping-software founder expects a stretch of waiting while configuration files get written, with nothing in front of her to look over.

Anthropic's launch-your-agent skill for Claude Code fills that gap on purpose. The moment a founder approves the brief (the design read back after the interview), the skill has Claude generate `agent-overview.html` and open it immediately. The stated reason is to give her something to look at while the rest is built. Only then are the build sheet, `build-sheet.json`, and the other files for her Claude Managed Agents setup emitted into `./my-agent/`.

The page is a static "spec sheet" of every primitive in use: agent, rubric, tools, connections, memory, schedule, evals and next directions. Claude Code writes it once and later edits it in place; it is not a script she runs.